**How money is typed in the Claude API Beta reference**

Two beta types in the Claude API deal with money. When a sum has to be expressed in a specific currency, the object that represents it is `BetaMonetaryAmount`. For the currency itself there is a type with a single permitted value, the string `"USD"`, and the Claude API's Beta reference names that type `BetaCurrency`.

```
BetaMonetaryAmount object
BetaCurrency = "USD"
```